**I linked my customer's Bedrock project and saved their bucket. Is EFS on now, or is there a switch somewhere?**

There is one more step. Enterprise Frontier Safeguards (EFS), which keeps retained Claude prompts and responses in storage that the customer controls, is turned on by enrolling the end customer's Amazon Bedrock project. As the platform, you run this AWS CLI command with that project's ID:

```bash
aws bedrock put-trusted-access-program-project-enrollment \
  --program-identifier anthropic-efs \
  --project-identifier "$PROJECT_ID" \
  --opt-in enabled \
  --region us-east-1
```

The program identifier is `anthropic-efs`, and `--opt-in enabled` is what switches EFS on. Enrollment is per project, so each end customer who uses EFS needs their own run of the command.